# Permissions and sandboxing in Claude Code, versions 2.1.186 to 2.1.193

Claude Code is an agentic coding tool that runs commands on a developer's behalf. Several of its mechanisms decide what a command may do: permission prompts put to the user, the auto-mode classifier, and the sandbox. Four releases in this range adjusted them.

The earliest change concerns background subagents. Before version 2.1.186, a permission prompt raised by a background subagent was auto-denied. From 2.1.186 the prompt surfaces in the main session instead. The dialog shows which agent is asking, and pressing Esc denies just that tool.

The sandbox changed twice. Version 2.1.187 introduced `sandbox.credentials`, a setting that stops sandboxed commands from reading two kinds of secret: credential files and secret environment variables. Version 2.1.191 then altered the sandbox network permission dialog. It had re-prompted on every connection. Now a host that the user allows with "Yes" is remembered for the rest of the session.

Auto mode received both a wider option and more explanation in version 2.1.193. The setting `autoMode.classifyAllShell` sends all Bash and PowerShell commands through the auto-mode classifier, where otherwise only arbitrary-code-execution patterns are sent. When auto mode denies an action, the reason for the denial appears in the transcript, in the denial toast, and among the recent denials shown by `/permissions`.